After a training workshop that ran from 09:40 to 11:20 UTC, the organizer asked for the Claude cost of exactly that window and got a row covering 09:00 to 11:00. This is how the Claude API's Get Cost By Dimension endpoint works when `time_bucket_width` is omitted: each row aggregates the requested range with `starting_at` and `ending_at` each rounded down to the hour.

```http
GET /v1/organizations/analytics/cost?starting_at=2026-09-15T09:40:00Z&ending_at=2026-09-15T11:20:00Z
anthropic-beta: analytics-usage-cost-2026-08-24
```

He can request 09:00 to 12:00 to cover the whole workshop, or add `time_bucket_width=1m` for per-minute rows over a range of at most 24 hours. The endpoint is in beta, requires an Admin API key or an API key with the `read:analytics` scope, and returns a 400 error to organizations with HIPAA readiness enabled.